About 250 words before the comparison table is the length Claude is given when someone asks for a connection plan or "can you connect X." That space holds a conditional recommendation per system with its reasons, an honest status stating that nothing is connected, what was confirmed and what remains open, and three questions labelled by who answers them. A short manual, export and API comparison and the saved plan's location come after. Walking through every access tier is excluded, as is claiming a check absent from the plan. This decision-first layout is Step 4 of the `custom-connector` skill in the Claude for Manufacturing plugin.